**When a serve request triggers a fresh scan check**

Most scan states let you predict how the Claude Enterprise Plugins API will answer a request to change the served version. One does not. With content scanning on, the API looks at the scan again during the request and answers according to what it finds: `400 scan_failed` when the scan could not run, `503` when there is still no result available. In this state the version's data also leaves open whether members are denied the plugin. It is `content_scan` with `status` `errored` and `reason` `scan_unavailable`.